Leila has just added Windsor.ai for CRM, a Claude marketplace plugin, for her dental supply business. She keeps her customers in Pipedrive, has not yet linked anything, and wants to see one real answer from her own data before lunch.

The plugin includes a skill for this stage, `crm-get-started`. Its job is to set up Windsor.ai for CRM and get the user to a first answer. The setup includes signing in to the Windsor.ai CRM MCP server and connecting a customer relationship management (CRM) system: HubSpot, Salesforce, Pipedrive, GoHighLevel, Zoho CRM or ActiveCampaign. Leila would sign in and connect Pipedrive. The skill covers reconnecting as well as connecting, so it is also the one that applies if she later has to link Pipedrive again.